Code that already calls `user_cost_report`, `user_usage_report`, `cost_report`, or `usage_report` under `/v1/organizations/analytics/` is using legacy endpoints of the Claude Enterprise Analytics API, which remain supported. The legacy label stops at those four and does not apply to that API's other endpoints. A team starting fresh on token usage and cost reporting, whether for a Claude Enterprise or a Claude Console organization, should build on the Usage and Cost Analytics API.